**Q: Order is under the vendor minimum. What options does the inventory-planner skill offer the owner?**

Three, in the sample message that the inventory-planner skill of Anthropic's small-business plugin gives Claude. The owner can order the extra case needed to clear the minimum, hold the order until the next item comes due, or split the order across two vendors. The sample sets out the shortfall first and closes with the choice:

```
Ferguson's minimum is USD 1,000. The order as sized comes to USD 888.
Clearing the minimum means one more case — 40 filters, USD 148, about 10 extra
days of stock at the 4.1/day rate.
Order the extra case, hold the order until the next item comes due, or
split it across two vendors?
```

Claude presents these options and leaves the pick to the owner.